**The `memory_store_id` path parameter of Archive a Memory Store**

`memory_store_id` is the only path parameter of the Claude API's beta Archive a Memory Store endpoint. Its type is string, and it holds the ID of the memory store (a named container for agent memories) that the request should archive. These IDs have the form `memstore_...`. The value goes into the URL shown below. Whichever store it identifies is archived for good, since archiving can't be reversed.

```
POST /v1/memory_stores/{memory_store_id}/archive
```